Timing in a file check follows the attachment, not the message. File checks are an Inference hooks feature, in beta for Claude Enterprise organizations, that sends details of covered claude.ai uploads to an organization's AI security server. Those details go to the server when the member attaches the file rather than when the member sends the message. Organizations should tell their members about this.